Looking for one shared class that configures any built-in tool of Claude Managed Agents in Anthropic's typed SDKs leads instead to a union. The toolset `agent_toolset_20260401` has eight tools, so the union has eight members, and the value of `type` determines which member a given `configs` entry (a per-tool override) is. The names follow the tool: web search maps to `BetaManagedAgentsWebSearchToolConfigParams`, URL fetching to `BetaManagedAgentsWebFetchToolConfigParams`, and the shell to `BetaManagedAgentsBashToolConfigParams`, with the remaining five tools each having a member too.